# Questions administrators ask about the limits of Claude Code controls

**Does a managed policy CLAUDE.md force Claude Code to obey a rule?**
No. The file, placed at the managed policy path, supplies behavioral guidance for Claude across the whole organization. The Claude Code client doesn't enforce it as a rule.

**Does `forceLoginOrgUUID` keep every login inside my organization?**
This managed setting covers claude.ai logins, which it restricts to your organization in the terminal, the VS Code extension, and the Agent SDK. Claude Console logins are a case where you shouldn't rely on it to restrict the organization. For gateway sign-in, Claude Code doesn't check the key. Versions before v2.1.212 applied it to terminal logins only.

**What happens to API key users once I set a login key?**
Setting `forceLoginOrgUUID` or `forceLoginMethod` (the key that restricts login to a specific method) blocks, at startup, any session authenticated by `ANTHROPIC_API_KEY`, `ANTHROPIC_AUTH_TOKEN`, or `apiKeyHelper`.

**Are cloud provider sessions blocked by those keys too?**
They're unaffected, with one exception: when one of those three credentials, or an API key saved by an earlier Claude Console login, is also present.

**Will our Windows endpoint detection sensor see Claude Code working in WSL?**
It won't see processes inside the WSL 2 utility VM, which is where the Claude Code process runs for a WSL session in Claude Code Desktop. Consult your vendor's WSL guidance for a Linux sensor to run inside the distribution and the exclusions it requires. For a record of Claude Code's tool calls in those sessions, set up OpenTelemetry events.